**We already have a homegrown tool called `browser`. Can it stay in the request while we try out Anthropic's version?**

Not under that name. When a Claude API request declares the browser use tool, the `tools` array can't also hold another tool named `browser`. That combination fails with `invalid_request_error` before Claude runs. Rename your own tool or leave it out of those requests.

A related rule limits the toolset to one entry per request. A second `browser_toolset_20260801` entry causes the same error, so check that merging tool lists from different parts of your code doesn't add it twice. You also can't avoid the clash by relabeling Anthropic's toolset, because its entry doesn't accept a `name`.